Ngozi curates her own list of add-ons for an engineering department and doesn't want the default catalog to appear. She already set a variable that silences background requests, but new machines keep getting the catalog anyway.

`CLAUDE_CODE_DISABLE_NONESSENTIAL_TRAFFIC=1` doesn't stop Claude Code's first registration of the official plugin marketplace, `claude-plugins-official`. Managed settings, which administrators control, do stop it, and any one of these is enough:

- A `strictKnownMarketplaces` allowlist that leaves the marketplace out.
- A `blockedMarketplaces` entry that names it.
- `CLAUDE_CODE_DISABLE_OFFICIAL_MARKETPLACE_AUTOINSTALL` set to `"1"` in the managed `env` block.

Since Ngozi already keeps an approved list, the allowlist fits her case. If her developers use Claude apps gateway, the registration can run before they sign in, so she delivers the choice in client-side managed settings as well as in the gateway policy.